**Q: Our simulation is slow. How does the finalize step in Clinical Trial Forecast deal with long runs, and does it check its output for gaps before wrapping up?**

The process in the skill's `sim_finalize.md` prompt (anthropics/life-sciences) says a model run that may take over 4 minutes goes in the background with `bg.py`, and the step then continues in a later part. Claude is also told to record the runtime. Before writing `finalize_log.txt`, it makes two completeness checks. First, every parameter id in `params.json` must appear in `parameter_metadata.json`, which the prompt suggests confirming with grep. Second, the parameter ids that each stage of `flow.json` lists under `params_used` must exist.